A brand color is written one way for screens and another way for print in the sample palette of the fictional Acme Corporation. Acme Navy, for example, is #003366 (RGB 0, 51, 102) in digital work, where its usage is body text and secondary elements, and CMYK 100, 50, 0, 60 with Pantone 2965 C in print. Digital entries pair hex and RGB with an intended use such as headers, warnings, errors or backgrounds, while print entries pair CMYK with Pantone. Both tables are in REFERENCE.md of the applying-brand-guidelines skill in Anthropic's claude-cookbooks repository.